Claude Academy's tutorial "Building AI-fluent organizations" gives leaders three conversation starters to use with one team, one for each lever of AI fluency. For mindsets, show the mindsets at a team meeting and discuss which are most important to the work. For skills, ask people for the hardest task they can complete with AI, and how they do it. For access, check what information the organization's AI tools can reach.